**Moving through a long Claude Code conversation by keyboard**

To reread earlier exchanges while the Claude Code CLI runs in fullscreen rendering (a research preview), you can hop between your own prompts with `{` and `}`, or reach either end with `g` and `G`, which `Home` and `End` also do. Smaller moves use `j`/`k` or the up and down arrows for one line, `Ctrl+u`/`Ctrl+d` for half a page, and `Ctrl+b`/`Ctrl+f` or `Space`/`b` for a whole page. These `less`-style keys belong to transcript mode, which you open from the prompt with `Ctrl+o`. Three keys leave it again: `q`, `Esc`, and a second `Ctrl+o`.